The comps-analysis skill in anthropics/financial-services offers a "Simple Version" template to start from, filled with sample figures for Microsoft, Alphabet and Amazon. A title block names the companies, the as-of date and the units. The Operating Metrics block shows LTM (last twelve months) revenue, year-over-year growth, gross margin, LTM EBITDA and EBITDA margin. The Valuation Multiples block shows market cap, enterprise value (EV), EV/Revenue, EV/EBITDA and P/E. Both blocks close with a blank row and then Median, 75th percentile and 25th percentile rows.